**How do I break one long CLAUDE.md into smaller files?**

Claude Code supports a path-to-file import syntax in CLAUDE.md: write an `@` followed by the path of the file you want to pull in. Move each group of rules into its own file, then point to those files:

```
@.claude/conventions/code-style.md
@.claude/conventions/testing.md
@.claude/conventions/workflow.md
```

Here the code style, testing and workflow conventions each get a separate file, so the project CLAUDE.md is no longer one wall of text.

One caution applies. At launch, Claude expands the imported files inline where you referenced them, so all of that text still loads up front. Imports are a tool for organizing a long file, and they do not cut the amount of context Claude has to read.